**`tool_use` blocks during a paused turn**

A `tool_use` block holds Claude's call to a client tool, one that your application runs. With Resumable Messages, the Claude API beta (header `resumption-2026-10-08`) that continues a paused turn with a token, the pause can land inside such a call. Don't parse an incomplete call, and don't run it. While the turn pauses, send each complete `tool_use` block back together with the turn's other complete blocks, and attach no `tool_result` to it.